Follow-up prompts let the user refine a post-earnings model update with Claude. One kind checks an assumption against the earnings call: "is my FY28 gross margin too aggressive? what did they actually say about out-year margins on the call". Another kind, asked in Claude Cowork, compares the reported result with the forecast: "how does the actual number compare to what I had in my model?"